**Q: Provisioning the copilot-kit-ag-ui finance demo fails with a 409 on the environment. What is it conflicting with, and how do I get past it?**

It is a name collision. A 409 on the environment from `ant apply` tells you that an environment called `quickstart-copilot-kit-financial-assistant-env` already exists in the workspace. The environment is the cloud container that the demo's Claude Managed Agent works in, and this quickstart in anthropics/claude-quickstarts defines it in a YAML file.

To fix it, open `environments/financial-assistant.yaml` and change the `name` field. Then provision again:

```sh
ant apply --yes agents environments
```

Keep this status code separate from a 403 or 404 from the same command. Those point to missing Managed Agents beta access or to a model that the org's data retention policy makes unavailable.